Extended thinking, the `"enabled"` thinking type with a fixed `budget_tokens` budget, has stable availability on seven platforms: the Claude API, Amazon Bedrock, Amazon Bedrock (`bedrock-runtime`), Claude Platform on AWS, Claude Models on Google Cloud (Anthropic managed), Claude Models on Google Cloud (Google managed), and Microsoft Foundry. The feature itself is deprecated, and requests that use it migrate to adaptive thinking and effort.